**Five meeting states handled in the Zoom plugin's example**

Five meeting states get their own `case` label in the full-implementation example of the Zoom plugin's Windows Meeting SDK guide: `MEETING_STATUS_IDLE`, `MEETING_STATUS_CONNECTING`, `MEETING_STATUS_INMEETING`, `MEETING_STATUS_ENDED` and `MEETING_STATUS_FAILED`. Any other value falls to the `default` branch, which prints it as unknown:

```cpp
        default:
            std::cout << "[MEETING] Status: UNKNOWN (" << status << ")" << std::endl;
            break;
```

The function holding this `switch` is `MeetingServiceEventListener::onMeetingStatusChanged(MeetingStatus status, int iResult)`, the callback for meeting status changes. The plugin is partner-built and lives in `anthropics/knowledge-work-plugins`.